**Q: We serve our Zoom embed page through Nginx. I assume two add_header lines in the location block are enough to set COOP and COEP?**

That matches what the Web SDK Embedding guide in the Zoom plugin for Claude does. The plugin is partner-built and sits in Anthropic's knowledge-work-plugins repository, and its Nginx configuration puts both directives inside a `location /` block:

```nginx
location / {
  add_header Cross-Origin-Opener-Policy same-origin;
  add_header Cross-Origin-Embedder-Policy require-corp;
}
```

COOP stands for Cross-Origin-Opener-Policy and gets the value `same-origin`; COEP stands for Cross-Origin-Embedder-Policy and gets `require-corp`. The guide calls for this pair when a Zoom Meeting SDK or Video SDK page is embedded cross-origin with SharedArrayBuffer.